**Q: I saw a Temporal plugin in the Claude marketplace. Is it only for writing Temporal code, or does it cover more than that?**

It covers more than code. The Temporal plugin, listed in the Claude plugin marketplace at claude.com/marketplace/plugins/temporal, is described there as a "comprehensive skill for the entire Temporal lifecycle." The listing names four areas under that heading: developing applications, using the Temporal CLI (its command-line interface), running and managing Temporal Server, and working with Temporal Cloud. Application development is therefore one of four stated areas, and the other three concern the command line, the server and the cloud offering.